Unsynced memory edits disappear when a self-hosted worker process in Claude Managed Agents (beta) is killed outright, since a kill leaves no chance to run teardown. Avoiding that loss takes two steps. Confirm that the worker is canceled by SIGTERM and by SIGINT. Then allow a waiting period before any hard kill, so the worker can finish off a tool call in progress and upload changed files to the memory store. The signal that starts this clean stop is SIGTERM.